**Four out of five is not ready**

Agreement on four of five trial cases falls short when a grader for a Claude-powered app's eval is being reviewed. The one case that the app's owner would have scored another way shows that the grading criteria and the owner's judgment still diverge. The next steps are to iterate on the criteria, grade a new batch and compare again until the two match. Only after that, and after the owner explicitly agrees to the final version, is the grading method approved.